A research assistant in a biology lab is handed a Claude Code shortcut for processing a settings file, points it at a path where nothing exists, and has no idea what to do next. The shortcut's author, Dr. Lindqvist, wants newcomers to get guidance instead.

The file existence check pattern in plugin-features-reference.md, part of the command-development skill in Anthropic's plugin-dev plugin, covers this case:

```markdown
---
description: Process configuration file
argument-hint: [config-file]
---

Check file: !`test -f $1 && echo "EXISTS" || echo "MISSING"`

Process configuration if file exists: @$1

If file doesn't exist, explain:
- Expected location
- Required format
- How to create it
```

The `` !` `` syntax executes bash, `$1` holds the first argument, and `@$1` references that file. The test comes before processing and prints `EXISTS` or `MISSING`. When the file is missing, the command tells Claude to explain the expected location, the required format and how to create it.